**I want Claude Code to react whenever something happens in my GitHub repo. If a PR gets updated twice, does the second run continue the first one's conversation?**

For the reacting part, attach a GitHub trigger to a cloud scheduled task, which is a saved prompt with repositories and connectors that runs automatically (formerly called a routine, currently in research preview). When a matching event occurs on a connected repository, the trigger starts a new session without any action from you.

The second run won't continue the first. Claude Code doesn't reuse sessions from one event to the next, so two updates to a pull request give you two independent sessions. The Claude GitHub App has to be installed on the repository for the trigger to work.